**Well-known shared issuers in Claude API federation rules**

GitHub Actions, GitLab, Buildkite, Terraform Cloud and Google are well-known shared issuers, and a Claude API federation rule on any of them must constrain tenant identity. Three forms satisfy the requirement: an identity-bearing claim, a tenant-pinning subject prefix such as `repo:YOUR_ORG/...`, or a CEL condition that references one of those identity claims, for example `claims.repository_owner`. These constraints go in the rule's `match` object, which holds the conditions the verified JWT must satisfy.